REVIEW.md of the Anthropic Terraform provider sends most review effort to where the `breaking-changes` CI job is blind:

- API interactions: `Configure`, `Create`, `Read`, `Update`, `Delete` and `ImportState`, including the models' `json` tags and marshalling, not only the schema
- value rules whose limits never show in an error message: regular expressions, custom validators, semantic equality
- `RequiresReplaceIf` and `ModifyPlan` conditions that depend on particular values or on one field changing alone
- the contents of files the provider reads
- state upgraders, import parsing, sensitivity and version gates